**`enum` in a structured outputs schema**

An `enum` list on a field gives the values that Claude can choose from when structured outputs is used in the Claude API. On a repair ticket, this field definition inside `properties` limits the kind of worker to four options:

```python
"trade": {
    "type": "string",
    "enum": ["plumbing", "electrical", "heating", "other"],
},
```

One caution applies even to Claude Opus 5: Claude might change a value's capitalization. The app should ignore capitalization when it reads the value.